**`invalid_request` from the revocation endpoint**

`invalid_request` from `https://auth.claude.com/v1/oauth/revoke` marks a missing or invalid parameter in Claude Platform OAuth (beta). It is returned when the request has none, or more than one, of `token`, `connection_id`, and `user_profile_id`, when an ID is malformed, or when a credential appears in the URL query string. Like most refusals from this endpoint, it arrives as HTTP 400 with a JSON body containing `error` and `error_description`.